**Only two people still use Claude Code here. If I archive its workspace during cleanup, everyone else is unaffected and I can reverse it later, yes?**

Wrong on both counts. Archiving the Claude Code workspace disables Claude Code sign-in through Console billing for the entire organization. The two current users are cut off, and so is any other member who tries to sign in that way afterward. Archiving a workspace on Claude Platform also can't be undone.

That workspace is where Claude Code mints each member's per-user API key at sign-in, which keeps its traffic separate from your other API workloads. If the concern is usage, cap its share of rate limits or set per-user monthly spend limits instead of archiving it.